`AnthropicClient` has a companion in the Claude API Java SDK, `AnthropicOkHttpClient`, and together they are the SDK's client classes. Their imports begin with `com.anthropic.client` / `com.anthropic.client.okhttp`. These client packages stand apart from the `com.anthropic.models` packages, where request and response types such as `MessageCreateParams` and `Message` are defined.

```java
// AnthropicClient, AnthropicOkHttpClient
import com.anthropic.client.*;
import com.anthropic.client.okhttp.*;
```